**Markdown image syntax for bundled images in a plugin README**

Markdown image syntax is the way to show a bundled image in the README of a plugin for the Claude plugin directory:

```markdown
![Screenshot](screenshot.png)
```

Other references to bundled images or fonts hold the plugin for a reviewer. That covers referring to them from commands, hooks, or scripts, and writing their paths in backticks or in a code block. This check has no title in the developer portal's report, which states the rule in words.